Flashcard answers in a study app used to fit comfortably inside a small output limit. The app ran Claude Sonnet 4.6 with no thinking, and the developer plans to carry the same limit over to Claude Sonnet 5.

That number deserves review first. `max_tokens` is a hard limit on total output, counting thinking and response text together. Claude Sonnet 5 runs adaptive thinking by default when a request has no `thinking` field, whereas Claude Sonnet 4.6 did not, so thinking can now draw from a budget that was sized for answers alone.

For a workload that had thinking off on Claude Sonnet 4.6, it is worth trying Claude Sonnet 5 with thinking on and a lower level of the effort parameter, which trades capability for speed and cost. Passing `thinking: {type: "disabled"}` remains available to turn thinking off entirely.